**App rules replaced on an SSH host**

An administrator of Claude Desktop on 3P (third-party) may find that the app's rules are not in effect in a Code session on an SSH host. If the host has Claude Code managed settings of its own, they take the place of the app's rules, except when they set `parentSettingsBehavior` to `"merge"`. Network access is a separate matter as well, since the key that permits SSH hosts places no limit on it. That key is `sshHostAllowlist`.